**Odd result in our self-hosted Managed Agents sandbox: the `read` tool can't open `/opt/data/input.csv`, yet the agent printed the same file through `bash`. Bug?**

That's the intended scope. The SDK's `AgentToolContext` confines five file tools (`read`, `write`, `edit`, `glob` and `grep`) to the working directory plus any directories in `allowed_roots`, spelled `allowedRoots` in TypeScript and `AllowedRoots` in Go. It is a guardrail for those tools only and does not constrain `bash`.

To let `read` reach the file, add `/opt/data` to `allowed_roots`. Don't reach for the old `unrestricted_paths` option, which is no longer accepted: passing it raises. If the agent should never touch that path, this confinement can't deliver that, because `bash` sits outside it.